**Why contracts in Downloads or Dropbox may be unreadable**

Documents kept in Downloads, Documents or Dropbox are out of reach for a project-scoped install, which can read only files in its current directory; users either move files into that folder or install user-scoped following QUICKSTART.md. To catch this early, Claude is told to give a single heads-up before the orientation when the working directory sits inside a project, and to ask whether to continue or pause and reinstall. No warning appears when working from the home directory. This is the install scope check of the cold-start-interview skill in Anthropic's commercial-legal plugin (claude-for-legal).